`prompts/STYLE_GUIDE.md` is the report style guide of clinical-trial-forecast, a skill in Anthropic's anthropics/life-sciences GitHub repository that estimates the probability that a registered clinical trial meets its goal. The guide is loaded ahead of the task instructions in every report-writing prompt: the narrative, the appendix, the summary, condensing, copy-editing and the claim-ledger edits. Where it conflicts with anything else in a prompt, the guide wins. Its opening instruction to Claude is to "Write like a careful human analyst explaining the case to a colleague, not like a machine emitting compressed facts."